Last week a museum's engineer rolled out fresh certificates for the link between Claude and the collections database, hit trouble, and reverted. One extra host may never have been switched back. Today the museum is verifying credentials, and the engineer's list shows only the original.

In a Claude Enterprise MCP tunnel check, a rollback adds an entry. The engineer's list names the certificate authorities (CAs) that should be on the tunnel. If you went back to the old CA and a proxy might still serve a certificate from the new one, add the new CA's fingerprint too. A proxy on an added host counts.

If the museum never recorded that fingerprint and a running proxy might still serve the new CA, the Owner revokes no certificate on the tunnel, contacts the Anthropic account team, and still checks the tokens.